Last week a backend team threw away a large prototype that Claude Code had helped build. Their Admin, Nikolai, expected the organization's line total to drop afterward, but it stayed put, and he suspects a bug.

The total is behaving as defined. "Lines of code accepted" is a usage metric in the Claude Code analytics dashboard at claude.ai/analytics/claude-code for Claude for Teams and Claude for Enterprise plans. It sums the lines of code that Claude Code's Edit and Write tools added or removed in accepted edits, so removals count along with additions. Rejected suggestions are excluded. Lines that someone deletes later do not reduce the total, which is why the discarded prototype still counts. To look at code that reached merged pull requests, Nikolai reads "LOC with Claude Code" instead, which relies on the public beta contribution metrics.